# Four files of a /math-proof:siege run compared

The `/math-proof:siege` skill in the math-proof plugin for Claude Code stores its work in a run directory, DIR. Four of its files differ in who writes them and what depends on them.

**DIR/problem.md** is written once, after a new run creates DIR and DIR/judge/ with `mkdir -p`. It is either a byte-for-byte `cp` of the problem file or the exact text of the invoking message. It is read in full immediately, since every judge brief and worker prompt includes it, and a resumed run never rewrites it.

**DIR/state.md** marks a run that has already started. When it exists, the skill confirms that problem.md matches the problem given and continues from the recorded phase, skipping any step whose output files are present. The skill stops instead if the problem differs or the file says "phase: finished". A finished run gets a pointer to proof.md, and to result-so-far.md if present. Either way the user learns that `DIR=<another directory>` selects a fresh run.

**DIR/judge/screen_r{r}.md** comes from the plan judge of the round after r, because the skill launches no separate screening step. Its OK or DEGENERATE verdicts are appended to the query lines in DIR/index.md, and nothing is re-run for a DEGENERATE one.

**DIR/result-so-far.md** appears only when the judge reports "Goal change: raised". It holds a copy of the earlier goal's proof and replaces any older copy. Its reader is a user who stops the run there, and no later step uses it. A problem that fixes its claim leaves nothing to raise the goal to, so the file is never created. The run's deliverable is proof.md in every case.